A billing coordinator at a law firm, Oksana, files every cost under a number that identifies the client and the matter. The firm's lawyers work in Claude projects, and she wants to know which matters that usage relates to.

One entry in the Claude changelog speaks to her case: "Tag projects with your charge codes or client-matter numbers and see most project spend grouped by tag. In beta." A tag here is a code attached to a project. Each project gets the firm's own charge code or client-matter number, and the spend is then grouped under those tags. The entry says most project spend, so Oksana should not treat the grouped figures as complete.

That entry labels project tagging as beta. A separate changelog entry says Project tags is now generally available for eligible Claude Enterprise organizations and covers projects, chats, and sessions.